On Google Cloud (Anthropic managed), the Claude API's beta List User Profiles endpoint is served from `claude.googleapis.com`. The URL includes your project from `ANTHROPIC_GOOGLE_CLOUD_PROJECT`, the location `global`, and the segment `claudeOrganization/invoke` ahead of `/v1/user_profiles`. The bearer token comes from `gcloud auth application-default print-access-token`. The call returns the organization's user profiles.

```bash
curl https://claude.googleapis.com/v1/projects/$ANTHROPIC_GOOGLE_CLOUD_PROJECT/locations/global/claudeOrganization/invoke/v1/user_profiles \
    -H 'anthropic-version: 2026-10-21' \
    -H "Authorization: Bearer $(gcloud auth application-default print-access-token)"
```